**Who renews the token when an agent runs on a customer's behalf?**

*I'm sketching our architecture and can't decide where the refresh loop lives. Anything to do before I build it?*

The loop lives in your back end. With Linked billing, the sandbox gets the customer's access token only. The refresh token stays out of it at all times; your back end performs each refresh and sends the new access token to the sandbox.

There is one step before building. Claude Platform OAuth is a Beta Service, and you should read section 4.1(b) of the [Linked Billing Beta Terms](https://www.anthropic.com/legal/linked-billing-terms) before running an agent in a sandbox this way. If that text raises a question, your Anthropic account team is the place to ask it.